**Q: The first few Claude calls my Go worker makes at boot never show up as spans, but later ones do. I set up OpenTelemetry lazily, once the job loop starts. Is that related?**

Most likely, yes. The Anthropic Go SDK traces through an OpenTelemetry tracer provider, the object that creates spans and passes them to an exporter. That provider has to be registered before the first SDK call you want traced, and your boot-time calls run before it exists. Move the registration ahead of them:

```go
provider := sdktrace.NewTracerProvider(sdktrace.WithSyncer(exporter))
defer provider.Shutdown(ctx)
otel.SetTracerProvider(provider)
otel.SetTextMapPropagator(propagation.TraceContext{})

client := anthropic.NewClient()
```

Here `exporter` is your span exporter, such as one from `stdouttrace.New`. Keep the propagator line as well, since Claude API spans cannot join the trace without it.